After a dropped connection, a client may be unsure whether the turn that introduced a `get_forecast` tool went through, and it sends the definition once more. On the Claude API nothing changes as long as the second copy matches the current `get_forecast` exactly. Had the description or schema differed, the resend would count as a redefinition and replace the tool from that point. This retry safety belongs to tools defined by value, through `tool_addition` blocks in `role: "system"` messages, under the `inline-tools-2026-09-15` beta.